An analyst new to her brand's advertising team asks for DoubleVerify (DV) numbers in Claude. The data tool needs to know which program the request concerns, and she does not have an identifier memorized.

In the DoubleVerify plugin for Claude, which is in Beta, the dv-program-context skill handles this step. It is used whenever a DV data tool requires a `program_id` argument, the value that identifies a program. The skill establishes which PIAM program to use for the current chat, and it does so in two steps. First it calls `list-my-programs`. Then it confirms the choice with the user. The analyst's part is to confirm the program she means, and the choice that dv-program-context establishes applies to the current chat.